`chat:increaseEffort` and `chat:decreaseEffort` are the Claude Code keybinding actions behind the effort shortcuts, which move the effort level one step up or down in the prompt input for the current session. Raising uses `Shift+Up` or `Ctrl+X =`, and lowering uses `Shift+Down` or `Ctrl+X -`. Unbinding every key listed for these two actions turns the effort shortcuts off.